`[UNCERTAIN: specific reason]` is one of the inline confidence markers used by the law-student plugin in Anthropic's claude-for-legal repository. When a skill attaches it, the skill is not confident on that specific call. The plugin's README gives three examples of such calls: a minority rule, a debatable issue-spot, and a jurisdiction the skill doesn't know well. A student who meets the marker should make their own judgment and check the underlying source.